On his first morning with a new computer, a procurement clerk has the zip file he exported from Claude Desktop on his old one, and an empty sidebar where his chats used to be.

Claude Desktop connected to Claude for Government loads that file through its import feature, where the organization allows it:

1. In Settings, under Import and export, select Import, then Choose file.
2. Pick the zip file, select Continue, then select Import.
3. Claude Desktop asks whether the file is your own export. He made it himself, so he selects Import as my own.
4. Read the dialog, which reports what came over, and select Done.

His chats then appear in the sidebar and his projects under Projects. Both computers need an up-to-date Claude Desktop and the same operating system.